**When a Claude Code customization loads: four cases to check**

A file that seems ignored by Claude Code may simply not have loaded yet, because each kind of customization has its own timing.

**Output styles load at startup.** Every Markdown file in `~/.claude/output-styles/` defines a set of instructions that adjusts how Claude works, such as a teaching mode, a review mode, or a setup for work beyond coding. In the terminal these files are read when Claude Code starts. After adding or editing one, restart.

**Workflows load at startup, under a condition.** Scripts in `~/.claude/workflows/`, which spawn and coordinate many subagents, load only when workflows are on. Each becomes a `/<name>` command in all your projects on the machine. If the command runs something unexpected, check `.claude/workflows/` in the project, since a workflow of the same name there takes precedence.

**Rules load according to their frontmatter.** The instruction files in `~/.claude/rules/` apply to every project on the machine and share the format of project `.claude/rules/`. A rule with no `paths:` frontmatter loads at session start. A rule with `paths:` loads on demand for matching files. A convention meant to apply throughout a session, such as a commit message format, should therefore omit `paths:`.

**`CLAUDE.local.md` loads alongside `CLAUDE.md`.** It holds your private preferences for a single project and belongs in the project root. The file exists only if you create it manually, and adding it to `.gitignore` is also your job.